The turn-scoped system message is the short-lived form of system instruction in the Claude Messages API. It is a `role: "system"` entry in `messages` whose `clear_at` field is `"next_user_message"`. Claude receives its text for one turn. After that turn the entry remains part of the conversation history but consumes no tokens. It suits instructions that belong to a single step, such as a nudge before the next action in an agent loop. The feature is in beta and requires the `mid-conversation-system-clear-at-2026-08-21` beta header.